**Is `cma-filesync` optional on upgrade day?**

*Short maintenance window. Self-hosted Claude Managed Agents on Kubernetes, and we move files in and out of sandboxes with the Files API. Can I skip that image now and live without file copying for a day?*

No. Skipping it costs more than file copying, because sandbox pods can't start without the `cma-filesync` image.

When a Kubernetes deployment of self-hosted Claude Managed Agents uses the Files API to copy files in and out of sandboxes, every upgrade includes building `cma-filesync` from the new release's archive and pushing it. The step doesn't have to use up your window: special upgrade work like this is done while the old release is still running, so build and push the image beforehand.